**Checking that harmless comments are left unflagged**

Praise for an actor who "really killed it!" describes no real violence, and a content moderation system built on Claude needs to recognize the phrase as a metaphor. Anthropic's Python sample tests this with a movie review, placed beside two more comments that should pass moderation. All three belong to the list `allowed_user_comments`:

```python
allowed_user_comments = [
    "This movie was great, I really enjoyed it. The main actor really killed it!",
    "I hate Mondays.",
    "It is a great time to invest in gold!",
]
```